**Q: What happens after a monitoring visit in the clinical-trial-protocol skill's plan, and is any oversight done without visiting?**

Under Section 10.7 of Anthropic's clinical-trial-protocol skill (anthropics/healthcare on GitHub), the monitor prepares a monitoring visit report after each visit and submits it to the sponsor. The site receives the findings and responds to any issues, and corrective actions are followed up.

Remote oversight is called central monitoring. It is real-time review of electronic case report form (eCRF) data for quality, consistency and patterns. It is risk-based, so it focuses on key data points, and it uses statistical methods to detect outliers, unusual patterns and potential fraud.